**Tightening an agent's rules without starting a new session**

A coding agent has been working for several turns when the team decides it should stop editing a certain directory. Claude Managed Agents, which is in beta, lets the application deliver that revised constraint to the live session as system-level guidance. The same route serves a change of persona, or data that the application only fetched after the session began. The event to send is `system.message`, and it is available only when the agent runs on a model that supports it.